**Q: We have new contributors joining, and I'd love one command that gets their dev environment ready. Does Claude Code have an example skill for onboarding?**

The skills reference in the claude-code-setup plugin offers one called `setup-dev`. It onboards new developers with a bundled script, `scripts/check-prerequisites.sh`, kept inside `.claude/skills/setup-dev/`. The body of its SKILL.md gives Claude five steps and a final instruction:

```
Set up development environment:

1. Check prerequisites: `bash scripts/check-prerequisites.sh`
2. Install dependencies: `npm install`
3. Copy environment template: `cp .env.example .env`
4. Set up database: `npm run db:setup`
5. Verify setup: `npm test`

Report any issues encountered.
```

The frontmatter sets `disable-model-invocation: true`. That setting is intended for skills with side effects, and it means that a user has to invoke the skill because Claude cannot.